Error code `-32021` is what Anthropic's Python upload sample for Claude connectors (`mcp` 2.3.0) raises when a call can't send the file that a tool needs. Three conditions must hold together: the call doesn't declare upload support, the file's `size` is above 0, and the file has no `data`. The error's data names the missing capability of the experimental files extension.

```python
from mcp.shared.exceptions import MCPError

FILES = "io.modelcontextprotocol/files"

if not can_upload and file["size"] > 0 and "data" not in file:
    raise MCPError(
        -32021,
        "This app can't send files to this connector, so the tool didn't run.",
        {"requiredCapabilities": {"extensions": {FILES: {"upload": {}}}}},
    )
```